**One exception for retention, none for HIPAA**

Self-hosted operation under Legacy ZDR is the single case in which Anthropic's managed agent sessions are excepted from their zero data retention (ZDR) ineligibility. Outside that case, ZDR does not apply. HIPAA has no such carve-out: the exclusion reaches every sub-feature, including memory stores that your own worker mounts in a self-hosted sandbox. Both statements describe Claude Managed Agents, which is in beta on the Claude API.